A tile importer's developer found two verification commands in a colleague's notes, with no label saying which one fits. Her stock-lookup tools run on Docker Compose, and setup has just issued a new server certificate.

On a Claude Enterprise MCP tunnel, the right command depends on where the certificate authority (CA) came from. If setup created it, both files are in `data/`, so run this in the deployment directory:

```bash
sudo openssl verify -no-CApath -no-CAstore -CAfile data/ca.crt data/tls.crt
```

If you supplied your own CA and key, stay on the host where setup ran and work from the directory that holds the new `ca.crt`. Replace `/path/to/mcp-tunnel` with the deployment directory:

```bash
sudo cat /path/to/mcp-tunnel/data/tls.crt | openssl verify -no-CApath -no-CAstore -CAfile ca.crt
```

Each one confirms that the CA signed the stored certificate. With any result other than `OK`, leave every CA unrevoked.